Developers building long-running Claude agents in Python (SDK v1.0 and later), C#, Go, Java or PHP should turn to server-side compaction when they want conversation history condensed. Each of these SDKs has a tool runner, and threshold-based server-side compaction works with it by passing the `compact_20260112` edit in the request's `context_management` parameter. What their runners lack is the client-side option called `compaction_control`.